Two engineers share a Team plan and sit next to each other, both on recent Macs. Kenji's Claude can resize an app window to reproduce a clipped modal. Aisha's can't, and she hasn't updated her tools in months. The organization's Owner says the capability is already switched on.

The likely gap is the installed version. Computer use, which lets Claude click, type and see the screen, is in public beta for Team and Enterprise plans. On those plans, the `computer-use` server shows up in the Claude Code CLI's `/mcp` list only with Claude Code v2.1.336 or later. Aisha checks her version in the terminal:

```bash
claude --version
```

If the number is older than v2.1.336, she updates Claude Code and looks in `/mcp` again. The CLI also requires macOS 14 or later and an interactive session.